How can Claude count the lines in a folder's CSV files, locate a string across Python sources, or archive a data directory? Each job is a single shell line: `wc -l *.csv && ls -lh *.csv` for processing data, `find . -name "*.py" | xargs grep "pattern"` for searching files, and `tar -czf backup.tar.gz ./data` for creating a backup. The Claude API feature that fits is the bash tool, through which Claude names the command and the developer's application executes it and returns the output.